**Q: scvi-tools died with `CUDA out of memory`. A colleague says reinstalling PyTorch fixes that. True?**

Not according to the scvi-tools environment reference in Anthropic's Bio-Research plugin. It attributes `CUDA out of memory` to exhausted GPU memory, and the fix it gives is to reduce batch_size or use a smaller model. Reinstalling PyTorch with the correct CUDA version is its fix for a different problem, a `Version mismatch` caused by PyTorch and CUDA being incompatible.

The same list of common issues has two more entries. `No GPU detected` means CUDA is not installed, so install a CUDA toolkit that matches PyTorch. `Import error scvi` comes from missing dependencies and is solved with `pip install scvi-tools[all]`.